**Worked example: two log entries and the close of a review**

Suppose an attorney runs `/privilege-log-review`, the privilege-log-review skill in the litigation-legal plugin of Anthropic's claude-for-legal repository, on a privilege log. The skill gives Claude this format for each entry:

```
Entry [N] ([Bates]): [✅ Priv | ✅ Priv + ⚠️ Flag | ❌ Not priv (assessed)]
```

**First entry.** An email from in-house counsel mixes legal and business advice. The call depends on dominant purpose, which is one of four subjective tests that the skill names, along with reasonable contemplation, common-interest scope and waiver by later sharing. For any call resting on such a test, the skill instructs Claude to leave the privilege designation in place and flag the entry. This one is therefore marked `✅ Priv + ⚠️ Flag`.

**Second entry.** A message designated privileged has no attorney involved anywhere. The fitting mark is `❌ Not priv (assessed)`, with a one-line reason. The designation stays where it is, because the skill forbids Claude to strip one based on its own assessment. The ❌ is written down as a recommendation for the attorney and does nothing to the log.

**Closing.** After the entries, the skill has Claude finish with the next-steps decision tree, a set of options defined in the `## Outputs` section of CLAUDE.md. Five branches are the default: draft the X, escalate, get more facts, watch and wait, and something else. The skill treats them as a starting point rather than a lock-in and tells Claude to customize the options to what the review just produced, here one flagged entry and one recommended removal. The tree is the output, and the lawyer chooses among its options.